Claude Code is a command-line interface for technical teams, including quantitative researchers, data engineers and platform teams building internal tools. It runs in the terminal or an IDE and is best suited to agentic coding inside a repo: building, refactoring and testing. Anthropic says finance firms use Claude Code to write and audit quantitative code, including trading logic and data pipelines under version control.